The weakest ratio of adoption to complexity was the measure by which core contributors, at a meeting, singled out three Model Context Protocol (MCP) features to deprecate. Two further points supported the choice: workable substitutes existed outside the protocol for each one, and MCP's defining model of resources, tools and prompts did not critically depend on any of them. The features were Roots, Sampling and Logging, and SEP-2577 (created on 2026-04-14) recorded the rationale.